On Monday a karaoke app's developer experiments with sorting support messages from a laptop. By Friday the same logic has to run unattended as a backend service that handles each new message. The developer wonders whether both places must prove their identity to Anthropic in the same way.

They don't have to. Ticket routing with Claude requires a credential for the Claude API, and the credential can match where the code runs. CLI sign-in, which means signing in through the command-line interface, is an option on a developer's own machine, so it suits the laptop experiments. Workload Identity Federation is an option for a service, so it suits the deployed router. These two are examples of suitable credentials. In this project, the developer signs in with the CLI while testing the classification prompt and sets up Workload Identity Federation for the service that classifies live tickets.